Marisol administers developer tools for a logistics company. A team has asked for pull requests in their GitHub repository to list outstanding approvers, and she wants to know what to arrange before she schedules the work.

The request matches Claude Approvals, a check on GitHub pull requests that reports who still has to approve. Her setup list has three items:

- A Claude organization that qualifies, with usage credits to pay for the model runs that a policy starts. A policy is the set of approval rules in `.claude/approvals.yml`.
- The Claude GitHub App, installed on the repository and also linked to the Claude organization.
- Permission to merge into the default branch, where the policy file has to be committed.

Going further takes more. Requiring the **Claude Approvals** check needs admin access to the repository, plus a paid GitHub plan for a private one.